Rate limits managed by Google Cloud come paired with billing as Agent Platform usage, and that pair describes Claude Models on Google Cloud (Google managed). Rate limits managed by Anthropic come paired with Google Cloud Marketplace billing, which describes Claude Models on Google Cloud (Anthropic managed). Knowing either half of a pair, the party that manages your limits or the route your charges take, is enough to name the offering a project uses.